The example summary in the tax-season-organizer skill, from Anthropic's Small Business plugin, ends with an assumptions list headed "Assumptions — review with your accountant". It covers the assumed 22% federal bracket, the assumed sole proprietor business structure, and the annualization of income as Q1 × 4. The list also states that state taxes are not included in the estimate and that retirement contributions, home office and vehicle are not applied.